**If I mark an escalation as urgent, that's enough to convey timing, isn't it? Adding a date feels pushy.**

The customer-escalation skill in Anthropic's customer-support plugin takes the opposite view. Among its best practices is to set a deadline and communicate it, and the reason it gives is that "urgency without a deadline is ambiguous." The word "urgent" does not tell the receiving team whether you mean today or this week, whereas a stated deadline does. The skill also lists a deadline among the things to include when escalating to leadership, alongside the specific decision or action needed.